**What does `Null = { "s3:if-none-match" = "false" }` mean? The double negative in the EFS bucket Terraform is throwing me.**

Read it as "this header must not be absent." The Amazon S3 Terraform setup file for a customer-held bucket with Claude Platform's Enterprise Frontier Safeguards (EFS) uses the condition to require `If-None-Match` on a write. S3 then refuses the write if the object name is already taken, which makes the permission create-only.

```hcl
Null = { "s3:if-none-match" = "false" }
```

It appears on the transcripts role's writes under `transcripts/*`, on that role's setup probe under `transcripts/test-setup/*`, and on the review role's writes to `review-summaries/*` and `review-notices/*`. The exception is `review-cases/*`: the `ReviewWritesCasesNamingTheKey` statement has no such condition, so case writes don't need the header.